`fallback-credit-2026-07-01` is the beta header that turns on fallback credit, the Claude Platform feature that bills a retry of a refused request on another model at cache read prices when it sends the refusal's token. Python SDK code places the value in the `betas` list of `client.beta.messages.create`:

```python
client = anthropic.Anthropic()
response = client.beta.messages.create(
    model="claude-opus-5-5",
    max_tokens=1024,
    cache_control={"type": "ephemeral"},
    messages=[{"role": "user", "content": "How do I prevent buffer overflows in C?"}],
    betas=["fallback-credit-2026-07-01"],
)
```

The header is required because the feature is still in beta.